Suppose a Swift developer notices that Claude's streamed responses misbehave in a `LanguageModelSession` and traces the fault to the package that links Claude with Apple's Foundation Models framework. The way to raise it is to open an issue in the project's GitHub issue tracker. Sending a patch as a pull request will not work for now, because external pull requests are closed for as long as the beta lasts. The project in question is Claude for Foundation Models, hosted as `ClaudeForFoundationModels` under `anthropics` on GitHub.